**Reviewing an upgrade script for a Claude Enterprise MCP tunnel**

Deleted routes should be gone after an upgrade, so a script that upgrades a Helm-installed Claude Enterprise MCP tunnel deserves one check before it runs: how does it supply the values? If it passes the entire file, as in `-f values.yaml`, it follows the recommended method. If it contains `--reuse-values`, replace that flag, since it can lead Helm to retain a route that was removed from the configuration. The file passed must be the complete one.